**This client must use exactly this key (Ruby SDK)**

By default the Anthropic Ruby client finds its own credentials: `ANTHROPIC_API_KEY`, `ANTHROPIC_AUTH_TOKEN`, or an `ant auth login` profile. That default is the preferred route on a development machine, where hardcoding a key is discouraged. A narrower situation exists too, in which the program has to supply one particular key itself. The constructor keyword for that situation alone is `api_key:`.

```ruby
client = Anthropic::Client.new(api_key: "your-api-key")
```